A developer who wants a worked example of a chatbot answering from tech news articles can find one in the Claude Cookbook. The bot plays a venture capital tech analyst, a role given to it by prompt, and it draws on the article collection through retrieval-augmented generation (RAG) in its naive form: context is fetched from a MongoDB database and Claude generates the reply from it. Richmond Alake published this notebook on March 6, 2024, under the title "How to build a RAG system using Claude and MongoDB".